**Q: Does a refusal just skip one step in Claude Managed Agents? I assumed the agent would drop the declined part and finish the rest of the turn.**

That assumption is wrong. A refusal in Claude Managed Agents ends the whole turn that was running, and the session moves to idle. The agent doesn't skip the declined piece and continue the same turn.

Because the session goes idle, the news reaches you through the `session.status_idle` event. Don't read "idle" as "the work finished": inspect `stop_reason.type` and `stop_details.type`, and if either one is `refusal`, the turn was cut off by a refusal. If your app shows progress for a task, that check is how it tells a refused turn apart from a turn that wasn't refused.